A controlled document that goes out to a customer or a supplier does not carry the table showing how its numbers were computed; under the Claude for Manufacturing plugin's rules, that table is kept internal. For skills that already produce "the structured data behind the report," the table is simply included in that data. Both placements concern the figures block, which Anthropic defines in the plugin's shared file `computed-figures.md`.